After months of using Claude daily for client letters and spreadsheets, a bookkeeper feels he has stopped getting better at it. He wants a short list of what to practice.

Anthropic's AI Fluency Index report (February 2026) provides one. It treats AI fluency, the skill of collaborating with AI safely and effectively, as a matter of degree that most people can develop much further. From patterns in Claude.ai conversations, it named three areas where many users could improve:

- **Staying in the conversation:** treat the first response as a starting point, then ask follow-ups, push back and refine.
- **Questioning polished outputs:** when something looks good, ask whether it is accurate, whether anything is missing and whether the reasoning holds up.
- **Setting the terms of the collaboration:** tell Claude up front how to interact, for example "Tell me what you're uncertain about."